Summarizing the audit of a large eval case set means grouping findings by type of flag and presenting the top issues with example case IDs. That aggregation works on one structured result per case, which identifies the case, records each flag with its reason, and rates the case as `ok`, `review` or `broken`:

```
{"case_id": "...", "flags": {"ambiguous": {"flagged": bool, "reason": "..."}, ...}, "overall": "ok" | "review" | "broken"}
```

This object is the JSON verdict returned by the per-case LLM auditor.